**Annotated snippet: what each piece of a Claude keep-alive command does**

Claude's prompt cache stores the prefix of a request (the part that repeats from turn to turn) for 5 minutes by default. The shell command below extends that lifetime during a pause by replaying the last Messages API request in a form that generates nothing. Such a replay is called a keep-alive or pre-warming request.

```bash
jq '.max_tokens = 0 | del(.stream)' last_request.json | \
  curl https://api.anthropic.com/v1/messages \
    -H "x-api-key: $ANTHROPIC_API_KEY" \
    -H "anthropic-version: 2026-10-21" \
    -H "content-type: application/json" \
    --data-binary @-
```

- `last_request.json` holds the body of the previous request. Its prefix must stay identical down to the byte.
- `.max_tokens = 0` turns the replay into a refresh. The call renews the cache entry's lifetime, produces no output, and is billed at little more than the cache read.
- `del(.stream)` removes the streaming flag if it was set, because a request with `max_tokens: 0` cannot stream.
- The three `-H` lines are the headers shown here, but the rule is to repeat whatever headers the original call carried. When that call sent an `anthropic-beta` header, add it too. Otherwise the API rejects the beta-gated fields in the replayed body.
- `--data-binary @-` sends the edited JSON that arrives through the pipe.

Check what the saved file contains before replaying it. A body with the top-level `compaction` parameter is rejected at `max_tokens: 0`, so a compaction request from compaction on demand is the wrong thing to re-send. Bodies that set `thinking.type: "enabled"`, structured outputs, or a forced tool choice are rejected as well, and those workloads should use the 1-hour cache duration.